A people-directory widget on a nonprofit's intranet lists who belongs to each Claude Enterprise group. The developer wants readable names and has been splitting email addresses at the dot to approximate them, with awkward results.

A member record from the Compliance API endpoint `GET /v1/compliance/groups/{group_id}/members` includes these fields:

```json
{
  "user_id": "user_01WxYzAbCdEfGhJkMnPqRsTu",
  "email": "priya@example.com",
  "created_at": "2025-06-01T10:00:00Z",
  "updated_at": "2025-06-15T14:30:00Z"
}
```

For the person's full name, the place to look is the organization users list, `GET /v1/compliance/organizations/{org_uuid}/users`. Its records carry `id` and `full_name`. The widget can load that list, index it by `id`, and look up each member's `user_id` to display a name such as Priya Sharma. Both endpoints require a Compliance Access Key with the `read:compliance_user_data` scope, so one key handles the two calls.